**Q: My raw curl call to `/v1/memory_stores` in Claude Managed Agents was rejected over its beta header. I assume I should add the memory beta value next to `managed-agents-2026-04-01`?**

Replace it rather than adding to it, because sending both values on one call returns a 400. According to the CMA API reference in Anthropic's launch-your-agent skill, the docs' memory-store examples now send this header on `/v1/memory_stores…` calls in place of `managed-agents-2026-04-01`:

```bash
-H "anthropic-beta: agent-memory-2026-07-22"
```

The SDKs and the `ant` CLI make this swap for you, so it matters for hand-written requests. Change the value for that call only. Attaching a memory store is a session call, and it keeps `anthropic-beta: managed-agents-2026-04-01`.